**Q: I'm new to B2B advertising and want feedback on our LinkedIn ads themselves, like the wording and the page people land on. What would the LinkedIn Ads Optimizer plugin look at, and what does it work from?**

The skill to use is `linkedin-ads-creative`, included in the LinkedIn Ads Optimizer – Automations.app plugin in the Claude marketplace. It audits LinkedIn B2B ad creative, formats, copy (the ad's wording), landing pages and offer-message match, meaning whether the message fits what is being offered. For input, the listing says the skill works "from approved screenshots or existing assets." Its role is to audit that material, and like the rest of this read-only plugin from Automations.app, it makes no uploads or account writes.